**New to this. Can I just point my Claude browser agent at my everyday browser profile? It's already logged in everywhere, which would save me a lot of setup.**

That convenience is the problem. With the beta browser toolset in the Anthropic Python and TypeScript SDKs, Claude navigates, reads and interacts with pages through a driver, the code that operates the browser. Before running a driver on anything other than a throwaway browser, choose the profile deliberately.

Test each signed-in account with one question: would you hand its data and its actions to Claude? If the answer is no for any account, use a profile that isn't logged in to it. The other step to take first is writing a URL policy, because the SDK checks no URLs without one.